**Q: Lint automatically whenever Claude Code edits a file: which event and which hook type?**

`PostToolUse` with a command-type hook, following the Code Quality Checks pattern in "Common Hook Patterns", a reference in the hook-development skill of Anthropic's plugin-dev plugin. A command-type hook sets `"type": "command"` and supplies a shell command. The matcher is `"Write|Edit"`, naming the Write and Edit tools, and the command is `bash ${CLAUDE_PLUGIN_ROOT}/scripts/check-quality.sh`. The pattern is meant for running linters or formatters on file edits, and its stated use is automatic code quality enforcement.

```json
{
  "PostToolUse": [
    {
      "matcher": "Write|Edit",
      "hooks": [
        {
          "type": "command",
          "command": "bash ${CLAUDE_PLUGIN_ROOT}/scripts/check-quality.sh"
        }
      ]
    }
  ]
}
```